**Q: Firefox Control plugin: what can an assistant actually reach, and how does it connect?**

Four things are within reach: Firefox's tab management, browsing history, page search, and the text content of webpages. Firefox Control, from the Claude marketplace, is an MCP server, and it gives AI assistants access to those four areas over a local MCP connection. MCP stands for Model Context Protocol.

Its tool names line up with those areas. For example, `get-list-of-open-tabs` belongs to tab management, `get-recent-browser-history` to history, `find-highlight-in-browser-tab` to page search, and `get-tab-web-content` to webpage text. Webpage content carries a condition: the user must first give explicit consent for each domain through browser-side permissions.